For a tutoring service, Mei-Lin wrote code that estimates token counts for each exchange from character lengths and keeps a running total per student conversation. The estimates are rough, and the bookkeeping is one more thing to maintain.

Her conversations are sessions in Claude Managed Agents (beta), and the session object keeps these totals itself. Its shape is what Create Session (`POST /v1/sessions`) returns. Under `usage`, `input_tokens` is the total of input tokens consumed across all turns, and `output_tokens` is the total of output tokens generated across all turns.

```json
{
  "usage": {
    "input_tokens": 0,
    "output_tokens": 0
  }
}
```

Because each value already spans every turn of the session, Mei-Lin stores the most recent reading instead of adding readings together, which would count the same tokens repeatedly. Both fields are optional numbers in int64 format.